`accumulator.message(BookList.class)` returns the typed message when structured output is streamed with the Claude Java SDK. Here `accumulator` is a `MessageAccumulator`, the helper that builds the final message from streaming events, and `BookList` stands for the Java class that the structured output targets. Supplying that class as the argument is what yields the typed result.

```java
var typedMessage = accumulator.message(BookList.class);
```